**What's a turn-scoped system message for? I saw the term and can't tell when I'd want one.**

It is meant for repeated nudges where only the latest copy matters. Picture an agent harness on the Claude Messages API, running a model such as `claude-opus-5-6`, that prods the model after each batch of tool results with lines like "the user hasn't heard from you in a while" or "request independent reads together." If every nudge were an ordinary mid-conversation system message, copies would accumulate across the session. A turn-scoped system message renders for one turn and costs nothing afterward. The model therefore receives just the newest reminder, and your harness never has to delete anything from the conversation history to achieve that.